# Decision Guide: Where an `srt` Rule Belongs

Anthropic's Sandbox Runtime (`srt`) can take its config from built-in defaults, from a settings file, or from lines sent during a run over `--control-fd`. Four questions help in choosing among them.

**Are the defaults enough?** With no file at `~/.srt-settings.json`, `srt` allows no network access, permits no writes outside the default write paths, and leaves reads unrestricted. If that fits the command, no settings file is needed.

**Must the command start under the rule?** Put it in the settings file. `srt` begins reading the control channel only once the sandbox is up. An update written earlier waits in the channel, where it is not lost and cannot be overwritten by the starting config. It may be read while the command is still being wrapped, and it then becomes the config used for wrapping, filesystem rules included. That outcome depends on how long the wrap takes; on Linux, a deny glob over a large tree is long enough.

**Is it a setting that is fixed once the command runs?** Filesystem rules are already in the seatbelt profile (macOS), the bubblewrap argv (Linux) or the Windows ACEs. Credential masks were built at wrap time. The running proxy servers captured `network.parentProxy`, and whether TLS is terminated at all, when they started. A control line cannot change any of these afterward.

**Does it need to change during the run?** Open a descriptor and pass it in:

```bash
srt --control-fd 3 -- npm test
```

Here fd 3 is the read end of a pipe. Every line is one JSON object in the shape of the settings file, validated against the same schema. It is a complete config, not a patch: `network` and `filesystem` must be present, and any key left out goes back to its default.